A knowledge manager in a corporate legal department wants every stock reply laid out alike, so lawyers know where to look.

Anthropic's Legal Productivity Plugin (knowledge-work-plugins repository) supplies a markdown format in its legal-response skill. A header gives the template name, category, version, last reviewed date and approver. Seven sections follow, including escalation triggers (cases where the template should not be used) and a three-column variables table:

```markdown
## Template: {{template_name}}
**Category**: {{category}}
**Version**: {{version}} | **Last Reviewed**: {{date}}
**Approved By**: {{approver}}

### Use When
- [Condition 1]
- [Condition 2]

### Do NOT Use When (Escalation Triggers)
- [Trigger 1]
- [Trigger 2]

### Variables
| Variable | Description | Example |
|---|---|---|
| {{var1}} | [what it is] | [example value] |
| {{var2}} | [what it is] | [example value] |

### Subject Line
[Subject template with {{variables}}]

### Body
[Response body with {{variables}}]

### Follow-Up Actions
1. [Action 1]
2. [Action 2]

### Notes
[Any special instructions for users of this template]
```

She can copy this once per template and replace the braces and brackets with real content.